An agent sends a turn on a message thread (beta, Claude Messages API), and the reply declines it. Continuing from that reply's `id` is the wrong move. The agent should forget the stored previous response id, keep the declined turn out of its own conversation record, and start again with `thread={"type": "create"}` and the full history. The messages that were declined are dropped or reworded for that next request, though any `tool_use` block still awaiting an answer must get a `tool_result`. The condition to test on each reply is `stop_reason == "refusal"`.